**Getting a new release right now**

Yusuf hears from a teammate that a fresh Claude Code release is out, and he has a pairing session in ten minutes. Claude Code checks for updates at startup and periodically, but he doesn't want to wait for the next check.

One shell command applies an update immediately:

```bash
claude update
```

The output tells him what happened. If an update installed, a line ends with `to version <new version>`. If he already had the newest version, it prints `Claude Code is up to date (<version>)`. The command follows the release channel set in `autoUpdatesChannel`.

The wording differs when a package manager owns the installation: installs managed by Homebrew, WinGet or apk report `Claude is up to date!` instead. Those installations require manual upgrades by default, for example `winget upgrade Anthropic.ClaudeCode` on WinGet.